**Worked example: an Ether inventory rule in upsertRule form**

The tres-erp-rule-suggestions skill in the TRES Finance plugin keeps draft ERP accounting rules in a file called rules.json and converts each one into the `upsertRule` input that applies it on the Tres Finance platform. An inventory rule shows the conversion well. It should cover exactly one asset class: the skill warns that putting several asset classes into a single inventory rule breaks reconciliation, so every significant asset class receives a rule of its own.

Here is a converted rule, with the filter list shortened:

```json
{
  "type": "CUSTOM_RULE",
  "identifier": null,
  "name": "ETH Inventory",
  "accounts": {
    "inventory": {"name": "Digital Assets", "value": "uuid", "type": "asset"},
    "income": null,
    "expense": null,
    "fee": null,
    "gain": null,
    "loss": null,
    "unrealizedGainLoss": null
  },
  "filters": {
    "assetClassNames": [{"id": "Ethereum#verified", "name": "Ethereum", "symbol": "ETH", "isVerified": true, "assetClassId": null}],
    "wallets": [],
    "tags": []
  },
  "isIgnore": false
}
```

The condition `conditions.asset_class` has become `filters.assetClassNames`. Its `id`, written as `Name#verified` or `Name#unverified`, its `symbol` and its `isVerified` flag are taken from `erp.assetClassNames`.

A bare `accounts.inventory_account: "uuid"` in rules.json has grown into an object under `accounts.inventory` with `name`, `value` and `type`, filled in from `erp.allAccounts`. The other account fields follow the same pattern: `income_account`, `expense_account`, `fee_account`, `gain_account`, `loss_account` and `unrealized_gain_loss_account` become `income`, `expense`, `fee`, `gain`, `loss` and `unrealizedGainLoss`.

Fields the rule does not use still appear. The skill specifies empty arrays for unused filter fields, as with `wallets` and `tags` above, and null for unused account fields.